A parking-garage kiosk assistant has a function that should accept only what the driver typed, yet its parameter has always been the catch-all message type, with a comment warning callers not to pass anything else.

The Anthropic SDK versions for Claude API version `2026-10-21`, such as Python 2.0.0 and TypeScript 1.0.0, give each role its own type. `MessageParam`, formerly one type for all roles, is now a union of `UserMessageParam`, `AssistantMessageParam`, and `SystemMessageParam`. The beta type `BetaMessageParam` is divided the same way into `BetaUserMessageParam`, `BetaAssistantMessageParam`, and `BetaSystemMessageParam`.

The kiosk function can declare its parameter as `UserMessageParam` and lose the comment, while the full history keeps the `MessageParam` union. Nothing on the wire changes because of this split: the SDK's requests have the same fields and values as before.